# How the demand-intake Skill Ends a Session: The Closing Sequence

The `demand-intake` skill belongs to the litigation-legal plugin in Anthropic's claude-for-legal GitHub repository. It gathers context before a demand letter is written and records it in a structured file, `intake.md`. Once the questions are answered, the skill's instructions give Claude three closing steps.

**First, before anything is saved: review.** Claude is told to show the user the draft intake and to point out whatever looks thin. The skill supplies this wording, in which the bracketed part is replaced with the actual gaps:

> Here's the intake. I notice [thin spots]. Before I save, anything to add?

**Second, after the save: handoff.** The intake is written to the following path, where the slug is a short identifier for the demand:

```
~/.claude/plugins/config/claude-for-legal/litigation-legal/demand-letters/[slug]/intake.md
```

Claude is then instructed to name the command for the separate `demand-draft` skill, which reads that file:

> Intake saved. When ready: `/litigation-legal:demand-draft [slug]`

**Third, to close: a next-steps decision tree.** The tree is a set of options for the lawyer, laid out according to the `## Outputs` section of the plugin's CLAUDE.md configuration file. It has five default branches:

1. draft the X
2. escalate
3. get more facts
4. watch and wait
5. something else

Claude is expected to adapt these options to the intake it has just produced, because the skill describes the defaults as "a starting point, not a lock-in." It also assigns the choice plainly: "The tree is the output; the lawyer picks."